Documents from a specialized field, such as legal texts full of fine print and legal terminology, have their own recommended technique when Claude summarizes them. For this domain-specific material, the method to choose is guided summarization. The pairing is the third of six best practices listed at the end of "Summarization with Claude", a Claude Cookbook guide published in August 2024, which treats long documents under a separate recommendation.